Before leaving the lab, a graduate student tries to make his simulation session reachable from his phone. Claude Code answers with `Remote Control got an unexpected server response`, and he wonders whether his request ever arrived.

It did arrive. Remote Control is the Claude Code feature that connects the Claude mobile app or claude.ai/code to a session on his own computer, and this message says that the Remote Control server accepted the request. The trouble is the reply: it came back in a form that his installed version of Claude Code couldn't read. This happens at one of two steps, either while the remote session is being created or while its credentials are being fetched.

The fix therefore begins with an update. He exits Claude Code, runs `claude update`, resumes with `claude --continue`, and runs `/remote-control`.